To begin attaching a domain from chat with Claude, a user can start from "Connect my domain", "Use my own domain" or "Point my domain to my Notion page". To check on a domain, the suggested openings are "Is this domain free?" and "Is my domain working?". WeInc lists these five as the starters for its plugin, Domain for Anything by WeInc.